`CLAUDE_CODE_EVEN_MORE_DANGEROUSLY_SKIP_PERMISSIONS` removes Claude Code's prompt for critical-path `rm` and `rmdir` commands in `bypassPermissions` mode (v2.1.311 or later), with exceptions. When `permissions.blockReadsOutsideWorkingDirectories` is on, the prompt stays; remove the setting from every settings file that sets it to `true`, then restart `claude`. When a `PreToolUse` hook answers `ask` for a removal, the prompt also stays; change what the hook returns. Set the variable only in an isolated environment whose contents you can afford to lose.